The first guest to use a hotel's lobby concierge screen each morning waits noticeably longer than everyone after. The screen calls the Claude API with a long cached prompt, and it has been idle for hours.

Three techniques cover that first request after a quiet spell. Pre-warming readies the prompt cache before the guest arrives. A longer cache duration (TTL) and keep-alives serve the same gap. All three are billed, so the developer lists each option's cost next to the seconds it saves and compares them.

Pre-warming is worthwhile only where a person sees the wait on that first request. The lobby screen qualifies, since a guest is standing in front of it. The hotel's overnight job that summarizes maintenance tickets does not: nobody watches its first call, so pre-warming it would add cost with no visible gain.